Mei is wiring her company's Claude Code runners into central logging. Her first attempt collects only standard output and parses each line as JSON, and it produces parse errors and misses a startup failure. The runners serve a self-hosted environment, in public beta on Team and Enterprise plans.

Once logging is initialized, the runner writes its lifecycle log, including `[runner:fatal]` lines, to stdout and its debug output to stderr. All of it consists of plain-text lines rather than JSON. Base directory failures, such as `cannot create or write to base directory`, print to stderr before logging is initialized, so a stdout-only collector never sees them.

Mei needs to capture both streams. She can pass `--log-file`, which also lets `self-hosted-runner doctor` tail them, or she can use her platform's log collection.